**Q: Our monitoring tool posts alerts to PagerDuty through Events API v2, and I'd love to attach a graph and a runbook link, and maybe say which tool sent it. Is there room for that?**

There is. Alongside `routing_key`, `event_action`, `dedup_key` and `payload`, a `/v2/enqueue` body can carry four more top-level fields, according to the endpoint reference in the claude-tag-plugins `pagerduty-api` skill. `images` is an array of objects with `src`, `href` and `alt`. `links` is an array of objects with `href` and `text`, which suits a runbook link. The last two are `client` and `client_url`. They appear in the body like this:

```json
"images": [{"src": "https://...", "href": "https://...", "alt": "..."}],
"links": [{"href": "https://...", "text": "Runbook"}],
"client": "My Monitoring System",
"client_url": "https://..."
```